**Q: I asked Claude to pass a note to my other Claude Code session and got back "Not sent". In `/list-agents`, that row says `can't receive cross-session messages (off in that session)`. What do I fix?**

Fix it in the target session. That label has two possible causes: cross-session messaging isn't available in that session, or its `crossSessionInbound` setting, which controls incoming messages from other sessions, is `refuse`. Claude Code refuses the message before it leaves your sending machine, so nothing is waiting on the other side. The result under Claude's `SendMessage` call begins `Not sent` and names the reason, which tells you where to look.

After you resolve the cause in that session, a later listing no longer shows the condition, and Claude can message the session.